Request IDs were added to Claude API error response bodies on August 19, 2025. Before that change, the existing `request-id` header already carried the identifier, and the update did not remove it. A failed call thus exposed its request ID in both locations: directly in the body of the error response and in the `request-id` header.